The Close MCP server, which connects Claude to Close CRM via the Model Context Protocol (MCP), has nine tools whose names begin with `fetch_` in its Claude marketplace listing:

- `fetch_contact`
- `fetch_lead`
- `fetch_lead_status`
- `fetch_lead_smart_view`
- `fetch_opportunity`
- `fetch_opportunity_status`
- `fetch_pipeline_and_opportunity_statuses`
- `fetch_email_template`
- `fetch_sms_template`

Three of these names refer to leads, three mention opportunities, two refer to templates and one refers to contacts.